Rafael just rewrote the retry logic in a warehouse inventory service and added tests for it. He cares about two things, whether the tests are thorough and whether failures are handled, and a full review would cover more than he needs.

The `review-pr` command in the PR Review Toolkit plugin takes review aspects, keywords that name what to examine, as space-separated arguments. Rafael passes two of them, and the review covers only test coverage and error handling:

```
/pr-review-toolkit:review-pr tests errors
```

A single aspect is passed the same way. This form reviews only code comments:

```
/pr-review-toolkit:review-pr comments
```

The next form simplifies code, and it is meant for code that has already passed review:

```
/pr-review-toolkit:review-pr simplify
```